# How to Work Out When a Claude Prompt Cache Write Pays for Itself

Storing a prompt prefix in the Claude API's prompt cache costs more than sending it as ordinary input, so the saving comes from later reads. These steps find the break-even point. Rates are USD per million tokens (MTok), and the arithmetic assumes that each reuse hits the cache.

1. **Note the write premium.** A write to the 5-minute cache is 1.25x base input, and a write to the 1-hour cache is 2x. On Claude Opus 5.6 and 5.5 that is $5 and $8 against $4.

2. **Find the model's write rates (5-minute / 1-hour).** Claude Sonnet 5.6, 5.5 and 5 charge $2.50 / $4, and Sonnet 4.6, 4.5 and 4 charge $3.75 / $6. Claude Opus 5, 4.8, 4.7, 4.6 and 4.5 charge $6.25 / $10, and Opus 4.1 and Opus 4 charge $18.75 / $30. Claude Fable 5.2 and Mythos 5.2 charge $10 / $16, while Fable 5.1, Mythos 5.1, Fable 5 and Mythos 5 charge $12.50 / $20.

3. **Add the reads.** Claude Haiku 4.5 charges $1 for input, $1.25 / $2 for writes and $0.10 for a hit. Per MTok of prefix, two uncached uses cost $2. One 5-minute write plus one hit costs $1.35, already cheaper. One 1-hour write plus one hit costs $2.10, slightly more than not caching. A third use reverses that: $2.20 against $3.

4. **Check the tier on Claude Haiku 5.5.** For prompts up to 100,000 tokens, use $0.125 / $0.20 for writes and $0.01 for hits. For prompts over 100,000 tokens, use $0.625 / $1 and $0.05.

5. **Look up the hit rate per model.** The read multiplier is not uniform across Claude models, so Haiku 4.5's ratio cannot be reused everywhere.